A budget owner at a manufacturing company, Farid, assumed that connecting Claude to his planning data would be a look-only arrangement. He wants to know whether anything in the connection is about changing values.

The tool list for the Abacum plugin in the Claude marketplace shows that some tools are named for edits. Seven concern input tables or edits:

```
abacum_find_input_tables
abacum_describe_input_table
abacum_read_input_table_rows
abacum_preview_input_table_edits
abacum_apply_input_table_edits
abacum_edit_input_table_values
abacum_preview_version_edits
```

The first three names refer to finding, describing and reading input tables. Two carry the word "preview," one for input table edits and one for version edits. The remaining two, `abacum_apply_input_table_edits` and `abacum_edit_input_table_values`, are named for applying edits and editing values, and those are the ones that bear on Farid's assumption.